**The `forkSession` option in the Claude Agent SDK for TypeScript**

`forkSession` was introduced as an option in version 0.1.0 of the Claude Agent SDK for TypeScript. Resuming a session with this option branched the conversation. The feature, called session forking, allowed a developer to explore different approaches that all began from the same starting point, with each fork resumed from the existing session.